An online tea seller, Ignatius, wants to fill his sales pipeline, review his marketing each week and win back customers who stopped ordering. His only connected tool is Shopify. The three matching commands in Anthropic's Small Business plugin have different gates, the connectors needed to start.

`/marketing-monday` starts with any one of PayPal, Shopify or HubSpot, so Shopify qualifies. Connecting TikTok Ads adds the paid-spend layer.

`/reactivate` starts with a CRM, a payments connector (PayPal, Square or Stripe), or a storefront (Shopify or Square). A storefront alone suffices, because order history shows who bought what and when. A ledger and a support desk add invoice and service history.

`/grow-pipeline` is the one Ignatius cannot yet start on its gate: it needs Apollo or Clay, plus HubSpot.